A consultant named Tomás supports two clients who both sign in to Claude through Okta. One is a law office on an Enterprise plan, and the other is a small design studio on a Team plan. Both report login trouble, and he wonders whether the account setup and the login are sending different addresses in each case.

That problem is the Okta SSO/SCIM email mismatch: SCIM provisioning creates a seat under one email while single sign-on (SSO) presents another. It applies to Claude Enterprise plans and to Console organizations using SCIM provisioning. If the law office uses SCIM, Tomás should compare its mapping under Provisioning → To App with its email setting under Sign On.

The design studio is a different case. Team plans don't have SCIM provisioning, so this mismatch scenario doesn't apply to it, and Tomás can rule it out as the studio's cause.